Approval of Claude's Microsoft 365 connector is given once for a tenant (the organization in Microsoft Entra) by a Microsoft Entra Global Administrator. An administrator with a Claude account can approve from Claude, and one without can approve in Microsoft Entra. If an Owner sent a link from Claude, the administrator opens it, signs in, reviews the permissions, and accepts. The approval can cover permissions to change content, so the organization should choose what Claude can do as soon as it is granted.